A custom desktop extension, uploaded as an MCP Bundle (.mcpb file) for Claude Desktop, is scoped to one organization when it is allowlisted. After an Owner or Primary Owner of a Team or Enterprise plan adds it to the organization's desktop extension allowlist, the list of extensions that members are permitted to use, it belongs to that specific organization and can't be used across other organizations.